A transaction flow diagram from the TRES Finance plugin for Claude Code is never shorter than 230px. Above that floor, its height is node_centre_y + node_radius + 80, where the 80 leaves room for the gas arrow, which hangs 60px under the left wallet circle, plus its label and padding. The node centre comes from 50 + (N × 34) / 2, with N counting inflow and outflow arrows but not gas and each of them occupying 34px. These calculations are set out in the `tres-tx-story` skill.